With Claude Models on Google Cloud (Google managed), a Messages API request can include mid-conversation system messages, meaning `role` `"system"` entries appended to `messages` where a new instruction begins to apply. Support covers five model families. Fable and Mythos each contribute three versions: 5.2, 5.1 and 5. Opus contributes four: 5.6, 5.5, 5 and 4.8. Sonnet contributes two, 5.6 and 5.5, and Claude Haiku 5.5 completes the list.